**Renamed a memory without touching its text. Which `operation` shows up on the version? I expected something like "renamed".**

You will see `"modified"`. A memory version in a Claude Managed Agents memory store (public beta) is the immutable snapshot recorded for each mutation, and its `operation` field has three values:

| Call | `operation` |
| --- | --- |
| `memories.create` at a new path | `"created"` |
| `memories.update` changing `content`, `path`, or both | `"modified"` |
| `memories.delete` | `"deleted"` |

A rename is an update that changes `path`, so it lands in the middle row. This Python SDK call, for example, produces a `"modified"` version:

```python
client.beta.memory_stores.memories.update(
    mem.id,
    memory_store_id=store.id,
    path="/archive/2026_q1_formatting.md",
)
```

An agent's write to the mounted store is recorded as `"modified"` too.